When a Model Context Protocol (MCP) server has to remember something between tool calls, such as the contents of a cart, it has no session to store it in under SEP-2567 (created 2026-03-11). The server instead offers a tool that creates the state and gives back an identifier, and its other tools take that identifier as an argument. The model carries the value from one call to the next. SEP-2567 names this server-minted identifier an explicit state handle.